Kwame owns a six-person marketing agency. Two clients, a bike retailer and a dental chain, have asked him to help them show up when people put questions to AI assistants. He is browsing Claude plugins and wonders whether any were designed for a business like his.

OpenLens was. Its Claude marketplace listing says it is "Built for marketing agencies and brands doing generative engine optimization (GEO)." GEO is the abbreviation for generative engine optimization, and OpenLens serves that work by measuring how a brand appears in AI-generated answers.

The listing names two audiences, agencies and brands, so Kwame's firm fits the description, and so would either client if it did GEO with its own staff. He can connect OpenLens to Claude with "Add to Claude" at claude.com/marketplace/plugins/openlens.